**Refreshing one record without paging through the list**

With a local session ID already saved, there is no need to walk the whole list to see that session's current metadata. The Compliance API (Claude Enterprise only) returns one session from a user's machine as a bare object, so a parser should not look for the `data` array that list responses have. Prompts and replies are absent from this response; the separate `/messages` endpoint returns the transcript. Sending a badly formed ID yields 400 Bad Request. The call for this job is `GET /v1/compliance/apps/sessions/local/{session_id}`.